**Q: Our data lives in Snowflake and our pipeline is in Salesforce. I don't know SQL. Can Claude chart any of it?**

Claude Dashboards, announced in beta on paid plans on October 8, 2026, handles both. It connects to a company's data platform, such as Amazon Redshift, BigQuery, ClickHouse, Databricks, or Snowflake. You ask a question in plain language, and Claude pulls answers from the data, builds the dashboard, and keeps it current as the data changes. A request can be as simple as "Build a dashboard of this quarter's revenue by region." Claude Dashboards also works with your other connectors, so you can ask for a dashboard of your Salesforce opportunities.